Reconciling a project 404 from the Claude Compliance API means comparing the ID with recorded lifecycle events, which stay available even when the project no longer does. Expect a gap for projects removed by the organization's retention policy, since that removal produces no deletion activity. The events to look for are recent `claude_project_created` and `claude_project_deleted` activities in the Activity Feed, which `GET /v1/compliance/activities` lists.